**`nullable` in a schema returns 400 on Claude Opus 5.6**

*My structured outputs schema has `nullable` on a few fields. It has worked for ages on Opus 5.5. What changed?*

Claude Opus 5.6 is stricter about schema keywords. With structured outputs or strict tool use, it returns a 400 error for most keywords that aren't part of JSON Schema, and `nullable` is one of those nonstandard keywords. Acceptance on Claude Opus 5.5 is no guarantee that a keyword will pass on Claude Opus 5.6.

Go through the schemas you use for structured outputs and for strict tools, find each keyword that JSON Schema doesn't define, and remove or replace it. Audit more than `nullable`, since the error covers most nonstandard keywords.